Three writers on the same team were tired of giving an AI tool identical instructions every time one of them opened it. Asana addresses this with a feature called shared memory. Asana calls its AI agents "AI teammates," and shared memory, one of their key features, lets an agent retain information from previous instructions. Multiple users can then reuse that memory to finish tasks or jobs faster. Arnab Bose, Asana's Chief Product Officer, put it this way in Anthropic's article of September 29, 2026: "AI teammates can be coached and trained as if they were a person on your team." One restriction applies: only an agent's admins and editors can commit feedback to its permanent memory.